A ticketing platform for small theaters is porting its seat-recommendation feature from Python to Go and C#. The developer copies the region argument letter for letter from the Python client, and the Go code rejects the name.

With Claude Platform on AWS, the AWS region option is passed when the SDK client is created, and its name differs by language:

| Language | Region option |
| --- | --- |
| Python | `aws_region` |
| TypeScript, PHP | `awsRegion` |
| Go | `AWSRegion` |
| Java, Rust | `.region()` |
| C# | `AwsClientOptions.AwsRegion` |

The Go service therefore uses `AWSRegion`, and the C# service uses `AwsClientOptions.AwsRegion`. An alternative that looks the same in every language is to set the `AWS_REGION` environment variable:

```bash
export AWS_REGION='us-west-2'
```

All AWS commercial regions are supported. Since a workspace is bound to a single AWS region, the value to supply is the region of the workspace being called.